Create Workspace Member, the Claude API endpoint that adds a user to a Workspace, can be called with curl. This request adds a user as a workspace admin, reading the Workspace's ID from `$WORKSPACE_ID` and the key from `$ANTHROPIC_API_KEY`:

```bash
curl https://api.anthropic.com/v1/organizations/workspaces/$WORKSPACE_ID/members \
    -H 'Content-Type: application/json' \
    -H 'anthropic-version: 2026-10-21' \
    -H "Authorization: Bearer $ANTHROPIC_API_KEY" \
    -d '{
          "user_id": "user_01WxYzAbCdEfGhJkMnPqRsTu",
          "workspace_role": "workspace_admin"
        }'
```

The key is sent as a Bearer token in the `Authorization` header.